Before a quarterly review, Kwame, who administers the AI tooling at an architecture firm, needs a list of only the skills his colleagues made. So far he has fetched everything from the Claude API and deleted Anthropic's entries by hand.

The List Skills endpoint, `GET /v1/skills`, can do that filtering itself. Its optional `source` query parameter is a string that restricts the results to skills of one origin. It has two values:

- `"custom"` returns only user-created skills.
- `"anthropic"` returns only Anthropic-created skills.

Kwame wants the first:

```bash
curl "https://api.anthropic.com/v1/skills?source=custom" \
    -H 'anthropic-version: 2026-10-21' \
    -H "Authorization: Bearer $ANTHROPIC_API_KEY"
```

If he later wants to show the team which skills Anthropic created, he sends the same request with `source=anthropic`. The filter applies only when `source` is provided.